# Case Study: Two Teams, One Company, Different Routes to Claude

A logistics company runs on AWS, and two of its teams adopted Claude in the same quarter.

**The analytics team** wanted to work inside Amazon Bedrock's own ecosystem, so it chose Bedrock. It accepted the terms of a partner-operated service: AWS runs it, release schedules vary, and only a subset of Claude's features is offered.

**The routing team** asked for AWS-native IAM access control and AWS billing without giving up full Anthropic API parity. That pair of needs describes Claude Platform on AWS, which Anthropic operates rather than AWS. The company did not have to settle on one answer, because the two offerings coexist.

The routing team's code spans four languages, and setup fell into two patterns. Its Rust planner and Python notebooks switched on an `aws` option of the main `anthropic` package:

```bash
cargo add anthropic --features aws
pip install -U "anthropic[aws]"
```

These provide `anthropic::platforms::aws::Client::from_env()?` in Rust and `AnthropicAWS` in Python.

Its C# dispatch service and TypeScript backend needed packages made specifically for the platform:

```bash
dotnet add package Anthropic.Aws
npm install @anthropic-ai/aws-sdk
```

C# then constructs `new AnthropicAwsClient()`, and TypeScript does this:

```typescript
import AnthropicAws from "@anthropic-ai/aws-sdk";

const client = new AnthropicAws();
```

All four clients require an AWS region and a Claude workspace ID, which the team supplies through `AWS_REGION` and `ANTHROPIC_AWS_WORKSPACE_ID`.

**For discussion:** which requirement would have to change for the routing team to prefer Bedrock?